Theo writes and records songs for a living. A designer friend sent him a link to an AI course, and he assumed it was meant for visual people or programmers and that a musician would get nothing from it.

He is in the intended audience. The Claude Academy course "AI Fluency for creative work" addresses creators, writers, illustrators, designers, musicians and other makers. What it teaches is practical skill in collaborating with AI, organized by the 4D Framework. The four Ds are the framework's competencies: Delegation, Description, Discernment and Diligence. Theo can take the same course as his designer friend and practice those four competencies on songwriting, while she practices them on layouts and identity work.